The team behind a warehouse inventory assistant built on Claude keeps a spreadsheet of prompt drafts, each scored for cost and quality on their eval. The latest drafts land slightly above or below the best one, and nobody knows whether to keep writing more.

An eval-driven cost-reduction search has a stopping rule for prompt rounds. The incumbent is the best configuration found so far. The noise band is the range within which eval results vary by chance. Prompt rounds stop when two consecutive variants fail to beat the incumbent beyond that band.

In practice, the team compares each new draft with the incumbent. A draft that looks slightly cheaper but sits inside the noise band counts as a failure to beat it. One such miss allows another attempt. A second miss in a row ends prompt editing, and the incumbent prompt stays in place.